A prompt cache read on Claude Platform costs 10% of the base input price on Claude Mythos 5, 2.5% on Claude Mythos 5.2 and Claude Fable 5.2, and 5% on Claude Opus 5.6 and Claude Sonnet 5.6. No single percentage fits every model. A team that caches prompts and also sends work through the Batch API, where requests are 50% off, needs both sets of numbers. Prompt caching rates and batch discounts are each part of the full price list on the Pricing page.